**Q: A talk I attended mentioned that Agent Skills load in "levels." What happens at the first one? I missed the term the speaker used.**

The term is progressive disclosure, and its first level is discovery. With Agent Skills in the Claude API, Claude starts by loading each Skill's metadata, meaning its name and description, and uses that to determine which Skills exist. None of the Skills' full instructions are loaded yet.

Take Anthropic's PowerPoint Skill, `pptx`. At the first level, Claude knows it by name and description only. The full instructions arrive at the second level, when a request such as "create a presentation" is matched to that Skill.